**I keep seeing "dispatcher" in discussions of `cma-sandboxes`. What is the chart, and what does that piece do?**

`cma-sandboxes` is a Helm chart from Anthropic, published together with its images, for running Claude Managed Agents (beta) sessions on a Kubernetes cluster that you own. It follows the sandbox-per-session pattern, so every session has its own sandbox. The dispatcher is the component that makes this happen. It polls the work queue of your Managed Agents environment, and it assigns each session a dedicated pod. The dispatcher is also the only part of the deployment that holds the environment key, which means that the session pods where agents run don't have it.